**Troubleshooting: `output_tokens` is far larger than the text I received**

**Symptom.** A Claude API request with thinking active (Claude reasons before it answers) returns a short reply, yet `usage.output_tokens` is much higher than the visible text suggests.

**Cause.** This is expected. `usage.output_tokens` is the billed figure for the response, and it covers the full thinking. It is not a count of what you can read.

**Check.** Look at the breakdown in the `usage` object:

```json
{
  "usage": {
    "input_tokens": 64,
    "output_tokens": 505,
    "output_tokens_details": {
      "thinking_tokens": 163
    }
  }
}
```

Here 505 output tokens are billed, and `usage.output_tokens_details.thinking_tokens` says that 163 of them went to thinking. The 163 sit inside the 505, which leaves 342 for other output.

**If the remainder still looks large.** See whether the response included progress updates. They count toward `output_tokens` at their full length, and `thinking_tokens` excludes them. Subtracting `thinking_tokens` from `output_tokens` therefore leaves the progress updates in the remainder along with the answer.

**A fix that doesn't work.** Switching the thinking `display` value, the setting for how much reasoning is shown, saves nothing. The charge is identical for all `display` values, so concealed thinking costs the same as shown thinking.

**A related detail.** The system prompt you wrote is not the only one involved. For as long as thinking is active, the Claude API adds a system prompt to support it, which is worth knowing when you compare a request with thinking to one without it.